Two routes to a scientific figure are available from within Claude through one marketplace listing. The first is to search a library of existing scientific templates. The second is to have AI generate a custom figure as a first draft. Both come from the BioRender connector, and the template library being searched is BioRender's own.